Rafael is setting up two automated identities for his startup: one for a test runner and one for a job that helps manage the organization. He wants the second to hold the higher role and wonders how to ask for it.

Create Service Account in the Claude API (`POST /v1/organizations/service_accounts`) has an optional body parameter, `organization_role`, which sets the org-level role. It takes `"developer"` or `"admin"`. For the test runner Rafael can leave it out, since the default is `developer`. For the management job he states it:

```json
{
  "name": "org-manager",
  "organization_role": "admin"
}
```

One warning applies to the second request. Creating an `admin`-role service account may require an interactive credential, meaning a user OAuth token or a Console session. Rafael should be ready to do that step as himself and not count on an unattended script.